**`claude_computer_use_enabled`**

The update type `claude_computer_use_enabled` (`ClaudeComputerUseEnabled`) in the Compliance API activity feed records a change to an organization's "Computer use" setting. This setting decides whether members may let Claude see the screen and use the mouse and keyboard of their own computer, and it covers only members whose role allows it. The boolean `current_value`, which gives the setting immediately after the change, is always set. `previous_value` is an optional boolean or null.